**The `mcp_toolset` object inside a mid-conversation `tool_addition`**

`mcp_toolset` is the object that offers an MCP connector server's tools in a Claude Messages API request. When it appears as the `definition` of a `tool_addition` block, the beta block that adds tools through a mid-conversation system message, it is the same object you would place in the `tools` array. Its `default_config` and `configs` fields are accepted there too. A minimal version names only the server:

```json
{ "type": "mcp_toolset", "mcp_server_name": "calendar" }
```

Using it this way requires the `inline-tools-2026-09-15` beta header and one `mcp-client` header.